**Letting Claude upload to your team's bucket in auto mode**

If Claude regularly needs to send files to a particular storage bucket, domain, or service, you can mark that destination as trusted so that the data transfer is allowed by default. Trust of this kind covers moving data there and nothing more: a destructive step or a credential operation against that infrastructure is not included. In Claude Code's auto permission mode, which relies on a classifier model to check actions, the place to list these destinations is the `autoMode.environment` setting.